An accounting manager at a software startup asks whether one tool can carry his team from the first accrual of the month through to the profit and loss statement, and whether he can drop the results straight into a board report. The Finance plugin for Claude covers the first part. It supports month-end close, journal entry preparation, account reconciliation, financial statement generation, variance analysis and SOX audit workflows, and it assists with the full close cycle from booking accruals to generating the P&L. The answer to the second part is no. The plugin's marketplace listing warns: "All outputs should be reviewed by qualified financial professionals before use in reporting or filings." He therefore has a qualified accountant check each entry and statement before it goes into the report.